**There's an `rm -f slide-*.jpg` line in the middle of the pptx skill's render commands. That's just there to wipe old images, right?**

Yes. The pptx skill in Anthropic's anthropics/skills repository runs `rm -f slide-*.jpg` to clear stale slide images left over from prior runs. The line sits after the PDF conversion and before `pdftoppm` writes the new images:

```bash
python scripts/office/soffice.py --headless --convert-to pdf output.pptx
rm -f slide-*.jpg
pdftoppm -jpeg -r 150 output.pdf slide
ls -1 "$PWD"/slide-*.jpg
```

Because the deletion comes first, the `slide-*.jpg` files that the closing `ls` command prints are the ones `pdftoppm` has just produced from the current PDF. Those are the images Claude goes on to inspect.